Someone who prefers a browser to the `ant` CLI can still give a Claude Managed Agents session persistent memory. During session creation, three choices are made: which store to attach, what access the agent gets, and what instructions guide its use of the store. These appear as the Memory store, Access and Instructions settings of a memory resource in the Console at platform.claude.com. Anthropic's "Agents that remember" workshop picks Read & write for Access and attaches the resource to both of its test sessions.